**Canto's aims for its agents and its people**

Canto wants its AI-assisted areas to keep getting better and more autonomous, CEO Wain Kellum said in Anthropic's "Voice of the CEO" interview about the company's use of Claude. It also wants to keep teaching everyone at Canto to be a better builder so that they can future-proof themselves and thrive in what comes next. Kellum, who leads the digital asset management company, said he believes Canto owes it to its people to prepare them for the new era of how work gets done.